Per-message effort changes (beta) are persistent on Claude Sonnet 5.5: once added, a change applies to every later turn until another change replaces it. They need adaptive thinking. Raising effort for a single hard problem therefore takes two changes. In an interactive session at `low`, one change to `high` goes before the user's hard problem, and a second change back to `low` goes after Claude answers it.